**Briefing for Claude apps gateway administrators: Claude Code 2.1.284**

Claude Code is Anthropic's agentic coding tool. Its 2.1.284 release made four additions for teams that run the Claude apps gateway, covering spend display, telemetry export, identity provider authentication and policy checks.

**Spend limit in dollars.** The gateway spend limit began to appear with dollar amounts in `/usage` and in the status line, for example "$271.40 / $500.00 spent this month". The amounts show only when the gateway itself runs 2.1.284 or later. The status line's `rate_limits.spend_limit` also gained three fields: `used_usd`, `limit_usd` and `period`.

**Telemetry to Google Cloud.** Destinations under `telemetry.forward_to` gained this authentication option:

```
auth: { google: {} }
```

With it, telemetry can be exported straight to Google Cloud's OTLP endpoint, using the gateway's Google Cloud credentials.

**Certificate authentication.** Some identity providers issue certificate credentials instead of client secrets. For those providers, the release added certificate client authentication, named `private_key_jwt`, between the gateway and its identity provider.

**Startup warnings.** The gateway began to warn at startup about two states of a managed policy. One is an empty `availableModels`. The other is an `availableModels` that leaves out the model Claude Code starts on, in a policy that sets neither `model` nor `enforceAvailableModels`. An administrator who sees the second warning can compare the list with the starting model and check whether either of those two settings is present.